`catalog-listings`, `pricing-promotions` and `marketing-campaigns` are merchant flows in the anthropics/commerce-agents reference. `catalog-listings` calls `search_listings`, `get_listing` and `stage_listing_update`, and presents with `present_change_preview`. `pricing-promotions` calls `get_pricing_context`, `stage_price_update` and `stage_promotion`. `marketing-campaigns` calls `get_campaign_performance`, `get_listing` and `stage_campaign`. The pricing and campaign flows each have two presentation tools, `present_change_preview` and `present_metrics`.